`expires_at` is the timestamp at which a file in the Claude Files API expires. Once a file reaches it, the content can no longer be used. Downloading with `GET /v1/files/{file_id}/content` returns a 404 error. A Messages request that references the file by its `file_id` fails before inference, so the model never runs on that request.